`tfcompat`, the tool in anthropics/terraform-provider-anthropic that compares checkouts OLD and NEW, cannot detect how NEW plans a configuration that OLD validates but refuses to plan, such as one for an imported resource. It also cannot detect a destroy that OLD refuses, or type changes on computed data source attributes and on resource attributes that OLD holds only as null. Two cases are reported imprecisely: an attribute that became sensitive appears as a planned update instead, and a failure tied to no file or resource becomes one finding for the whole workspace.